Hiro is building an internal dashboard that shows which Claude Code plugin settings each workstation still lacks. His prototype scrapes human-readable terminal text with regular expressions, and it keeps breaking.

The `--json` flag of `claude plugin configure` (Claude Code v2.1.285 or later) gives him one JSON object on stdout. Its contents depend on whether he is reading or saving.

When reading, without `--values-stdin`:

```bash
claude plugin configure formatter@my-marketplace --json
```

the object carries the options' `schema` and `choices`, their starting `inputs`, and the `configured` and `unconfigured` option names.

When saving values from stdin:

```bash
claude plugin configure formatter@my-marketplace --values-stdin --json < values.json
```

the object carries the `saved` option names. It also carries the `unconfigured` names, but only when they could be read back, so Hiro's parser has to tolerate that field being absent.